# Decision guide: when the Zoom Scribe Fast Mode Node proxy fits

Anthropic's knowledge-work-plugins repository on GitHub has a partner-built section containing the Zoom plugin. That plugin's scribe skill offers the "Fast Mode Node Example", a small Node.js proxy that sits between a caller and Zoom Scribe and performs synchronous transcription. Its dependencies are `express`, `multer` and `jsrsasign`.

**Where is the media?**

The scribe skill recommends this pattern for two situations.

- *The caller uploads a file to your backend.* Your backend forwards the file to Zoom Scribe as a multipart request.
- *The caller already has a URL-accessible media file.* Your backend submits the JSON URL form.

**What happens in the URL case?**

When a request to the proxy's `POST /transcribe` route contains no uploaded file, the handler takes `file` from the request body and sends it to Zoom in JSON, next to `config`, the object of transcription settings. In this code, `token` is the signed JSON Web Token that authenticates the call.

```js
response = await fetch('https://api.zoom.us/v2/aiservices/scribe/transcribe', {
  method: 'POST',
  headers: {
    Authorization: `Bearer ${token}`,
    'Content-Type': 'application/json',
  },
  body: JSON.stringify({
    file: req.body.file,
    config,
  }),
});
```

**What will the caller receive?**

The reply is handled identically in both situations. The proxy reads what Zoom Scribe returned as text, without parsing it, and passes it along under the content type `application/json`. The HTTP status that the caller sees is the status that Zoom returned.

```js
const text = await response.text();
res.status(response.status).type('application/json').send(text);
```